**Troubleshooting Claude Fable 5 output in Claude Cowork**

Claude Cowork is Anthropic's agentic AI system for knowledge work. The remedies below come from Anthropic's July 16, 2026 article on using it with Claude Fable 5.

**Symptom: the prose has become clipped or difficult to follow.**
Anthropic notes that users may see a more terse or hard-to-follow style from Claude Fable 5 in longer sessions. Ask for a different style in the prompt, or add a line to the project instructions such as "use plain, straightforward, direct language." Anthropic said it had found that Claude Fable 5 follows standing instructions more closely than earlier models did.

**Symptom: a document does not sound like you.**
Give Claude your past writing through connectors or existing files, and have it save what it learns as a skill, a saved procedure that it can call on the next time similar work comes up. In the same article Anthropic reported that Claude Fable 5 is better than earlier models at using saved material when needed. If memory is turned on, check occasionally what Claude has recorded about your writing preferences.

**Symptom: a number in the finished work looks off.**
Ask "Where did this figure come from?" and Claude will point to where it came from.

**Symptom: a decision in the output is hard to explain.**
The run's record stays in the conversation. Scroll back over the steps that Claude listed, including the files it read and the tools it used, and expand its thinking to view the reasoning.

Anthropic's general review advice is to treat finished work as a colleague's, which means opening the files that Claude produced and reading them.